After calling a relevance-scoring service on her candidate passages, Wen, who builds a help-center bot, needs to recover which stored chunk each result refers to. She had started matching strings by hand.

String matching is unnecessary. The Claude Cookbook guide "Enhancing RAG with contextual retrieval" (September 13, 2024) shows the mapping in Python for Cohere reranking with `rerank-english-v3.0`. The `documents` list sent to `co.rerank` is built in the same order as `semantic_results`, the vector search output. Each item in `rerank_response.results` has an `index` that points into that list and a `relevance_score`:

```python
rerank_response = co.rerank(
    model="rerank-english-v3.0", query=query, documents=documents, top_n=k
)
retrieved_docs = []
for r in rerank_response.results:
    original_result = semantic_results[r.index]
    retrieved_docs.append(
        {"chunk": original_result["metadata"], "score": r.relevance_score}
    )
```

Wen looks up `semantic_results[r.index]` to get the chunk's metadata and stores `r.relevance_score` as its score.